**Who can configure a Google Cloud KMS key for Claude**

An administrator on Claude Models on Google Cloud (Anthropic managed) reaches the Claude Console from Google Cloud and meets the Claude Platform prerequisites as well as the general ones, with one substitution. Where Claude Platform asks for an Organization Admin, this product asks for the IAM role `roles/claude.admin`. Claude Enterprise accepts either a Primary Owner or an Owner. These are the role requirements for configuring customer-managed encryption keys (CMEK) backed by Google Cloud KMS.